A file that appears at a new location in a Claude Managed Agents memory store (public beta) is not always logged as a creation. Each memory version, the immutable snapshot of a change, has an `operation` value, and `"created"` comes from calling `memories.create` at a new path. If an existing memory was moved there by changing nothing but its `path` through `memories.update`, the version says `"modified"`. Edits to `content` and writes that the agent makes to the store's mounted directory get that same `"modified"` value.